**Q:** Logging the HTTP body shows a property from the Claude API that has no matching field in my version of the Go SDK's struct. I figured Go's unmarshaling just throws unknown keys away, so am I stuck until I upgrade?

**A:** You aren't stuck, because the Anthropic Go SDK keeps those keys. Every response struct carries a `JSON` metadata struct, and inside it is `ExtraFields`, a `map[string]respjson.Field`. Any property in the JSON response that the struct doesn't specify ends up in that map under its key. Look it up by name and call `.Raw()` to get the raw JSON value:

```go
body := res.JSON.ExtraFields["my_unexpected_field"].Raw()
```

This gives you a way to reach API features that aren't yet present in the SDK.